**Q: Do I have to install a Claude Code mod before I can try it? I'm still writing the thing.**

No installation is needed. Start Claude Code with the `--plugin-dir` flag, which loads a plugin directory for one session without installing it. A mod is a plugin with a JavaScript or TypeScript entry file, so the flag covers it. For a mod in a directory called `first-mod`, run this in your shell:

```bash
claude --plugin-dir ./first-mod
```

Point the flag at the directory that contains `.claude-plugin/plugin.json` and `hooks/`. Because the flag applies to one session, pass it again when you start another session where you want the mod. Use Claude Code v2.1.287 or later, which you can check with `claude --version`.